Semgrep, the cybersecurity company, reported several results from using Claude in Anthropic's case study. With Claude, Semgrep confidently labels 20% of security findings as safe to ignore. Users agree with that labeling at a 92% rate, and security researchers agree at a 96% rate. The case study also says Semgrep processes and analyzes thousands of security findings for its customers every day. These headline figures are not attached to a specific Claude version; the version the case study names elsewhere is Claude 3.7 Sonnet.